In an early prototype, a developer building a plugin reviewer for a blogging platform wrote the GitHub token into an environment variable inside the agent's sandbox. The agent runs test scripts from contributors' plugins, and any of those scripts could print that variable.

A Claude Managed Agents `github_repository` resource avoids this exposure. Its `authorization_token` never enters the container. When the agent runs `git pull` or `git push`, or makes GitHub REST calls against the attached repository, the traffic passes through an Anthropic-side git proxy. The proxy injects the token after the request has left the sandbox.

Code running in the container, including anything the agent writes itself, therefore cannot read or exfiltrate the token. The fix is to drop the environment variable and pass the token as `authorization_token` in the `resources` entry on `client.beta.sessions.create`.